**Q: My SKILL.md in Claude Code is turning into an essay because of all the background detail. Is there somewhere else to put it?**

Yes. Create a `reference.md` in the skill's folder, right next to `SKILL.md`, move the detailed material into it, and link to it from `SKILL.md`. The folder then looks like this:

```
SKILL.md
reference.md
```

Claude reads `reference.md` only when it needs that level of depth, so the detail stays available while the main file remains short. Don't forget the link: dropping the file in the folder is the first half, and pointing to it from `SKILL.md` is the second.